A progress bar seemed like a nice touch for a comic-book script service. When a long script from the overnight run came back unfinished, the developer planned to show the rest arriving word by word as it was resubmitted.

Word-by-word delivery is streaming, and the Message Batches API doesn't support it. That holds for Resumable Messages too, the Claude API beta (header `resumption-2026-10-08`) that continues a paused turn from a token. A request that sends its token back in a new batch must not be streamed. Its `params` carry the token like this:

```json
"resumption": { "type": "enabled", "token": "Er0BCkYIBxgC..." }
```

Switching the script to `/v1/messages` is a risky workaround, because a turn moved off the endpoint where it paused might fail with `resumption_token_unusable`. The service can report progress per round, reading results each time a batch ends.